**The Claude Cookbook's JSON recipes**

"Extracting structured JSON using Claude and tool use" (April 2024) is a Claude Cookbook recipe that pulls structured JSON data from various inputs through Claude's tool use capabilities. "Prompting Claude for 'JSON mode'" (March 2024) takes a different path: it gets reliable JSON output with prompting techniques and no constrained sampling. Alex Albert wrote both recipes.